When a Managed Agents session in the beta Claude API hits a transient error, it retries on its own, and its `status` reads `"rescheduling"` meanwhile. A session that is waiting on a user message or a tool confirmation reports `"idle"`, which is also what a session begins as. During active execution by the agent the value is `"running"`. Once the session is over, it shows `"terminated"`, and that value alone does not distinguish a completed session from one that ended in an error, since it covers both.